The balance between intelligence on one side and speed and cost on the other can be shifted without leaving the current Claude model, provided that model is one of several that support the relevant control. Doing so often gives a better outcome than changing models. The procedure is to begin at the level recommended for the model and let eval results direct any adjustment. The control is the effort parameter on Claude Platform.